Browsing a claims extract, a medical coding auditor notices provider numbers that look too short and procedure codes typed in lowercase. She asks whether the import would flag them. In the fraud-detection skill of Anthropic's anthropics/healthcare repository, the `validate.sql` script described in LOAD-CLAIMS.md includes two format checks, written as regular expressions:

```
billing_npi ~ '^\d{10}$'
hcpcs ~ '^[A-Z0-9]{5}$'
```

The first requires `billing_npi`, the billing provider's identifier, to be exactly ten digits. The second requires `hcpcs`, the procedure code, to be exactly five characters, each an uppercase letter or a digit. A nine-digit provider number fails the first pattern, and a code containing a lowercase letter fails the second. Claude runs the script after the converter and reports any validation failures along with the counts.